**Where an attempt goes when it runs out of time**

An eval case against the Claude API can exceed its hard limit on total running time, for example because a streaming connection hung. Giving that attempt a score of zero would count a plumbing problem as a model failure and contaminate the headline number. The harness therefore assigns no score. It logs the attempt with the failure class timeout in a file kept apart from the scored results, the `errors.jsonl` sidecar.